**`GET /v1/organizations/plugins/{plugin_id}/versions` as a pre-delete check**

The versions list of the Claude Enterprise Plugins API shows who uploaded each version, in `created_by`. Read all of its pages before an automated delete, because deleting a plugin also destroys versions that other people added. Each version must show an `api_actor` with one of your pipeline's `api_key_id` values. If even one does not, or has `null`, do not delete automatically. The Python SDK iterator fetches further pages as needed.

```python
client = anthropic.Anthropic()

versions = client.organization.plugins.versions.list(
    "plugin_01Hq3vX8kZcN2mB7pR4tY9wL", limit=50
)

for version in versions:
    print(f"{version.id}: {version.created_by}")
```